**Login stalls after the browser opens**

A contractor on an agency software team starts logging in from his terminal. A web page opens and never loads. His network team says the gateway address is already allowed, so he keeps restarting the tool.

When the standalone Claude Code command-line tool signs in through Claude for Government, sign-in finishes in the user's browser. Reaching the gateway from the terminal is only part of the path. The browser needs to reach three things:

- the Claude for Government host
- its sign-in service
- the agency's identity provider

These are the same browser destinations that Claude Desktop sign-in needs. He asks the network team to confirm that his browser can reach all three, in addition to the gateway address from the managed settings, which Claude Code itself contacts over HTTPS on port 443.